The `max_tokens` parameter was set to 0 on prompt cache keep-alive requests in Anthropic's August 26, 2026 runs on Claude Fable 5.1. A keep-alive request resends an unchanged prefix so that the 5-minute cache does not expire. Each one that was answered with `max_tokens: 0` refreshed the cache, and its response reported no output tokens. The earlier runs, on August 23, had sent these requests with `max_tokens: 1`.